**What wording belongs in the result that aborts an async tool call?**

On the Claude API, use a `failed` result whose `content` has three parts in order: whatever identifies the work (such as the job ID), any output that you haven't sent yet, and a fixed closing text.

```json
{
  "type": "tool_result",
  "tool_use_id": "toolu_01",
  "content": "Job 12: FAILED test_login. This tool call was stopped before it finished. Its outcome is unknown.",
  "status": "failed"
}
```

The closing text is `This tool call was stopped before it finished. Its outcome is unknown.` Keep in mind that this block is only a notice to Claude that the call has ended. The job itself keeps going until your own code stops it.